Neither the Anthropic account team nor the Verification Portal (Anthropic's program application site) should receive a confirmation that the current organization has no protected health information (PHI), if the Claude customer holds two things at once. Those two things are a Business Associate Agreement (BAA) with Anthropic and Legacy Zero Data Retention (ZDR). For such a company, a new organization is where it uses Enterprise Frontier Safeguards (EFS), the beta program that it was seeking.